Enterprise Frontier Safeguards (beta) requires Anthropic Human Review to be off. While Anthropic Human Review is on, a small, specialized team at Anthropic can review what automated safety monitoring finds, that is, signs of serious misuse in prompts and responses. Keeping it on is possible only for a workspace that is on Anthropic-managed storage.